A solutions architect wondered why the same kind of AI agent gave thin, generic results in one deployment and useful ones in another. One lesson from monday.com's rebuild around Claude speaks to this: capability needs infrastructure to match. In Anthropic's August 20, 2026 article, monday.com's team says agents perform at a different level when they are grounded in three things, namely live project data, team history, and structured workflows. The team adds a condition about size, which is that at enterprise scale the backend has to hold. monday.com acted on this by investing in monday DB for its data infrastructure alongside the agent layer. The architect checked what each deployment's agent could actually see, and whether the systems beneath it could carry a whole organization's load.